Access to Claude's Compliance API divides into four permissions, three for reading and one for deleting. Activity Feed events come with `read:compliance_activities`. Chats, projects, session transcripts, and user listings come with `read:compliance_user_data`. Organization names, roles, groups, and settings fall under `read:compliance_org_data`. Removing user content takes `delete:compliance_user_data`. These four are the scopes a Claude Enterprise owner can choose from when creating a Compliance Access Key.